More boldness at a product launch and more warmth when responding to an incident is how a "bold and warm" brand adjusts to context. Both qualities stay present in each message, with a different weighting. The underlying principle is that voice attributes do not change, while tone raises or lowers each one to suit the situation. Anthropic's Marketing plugin states this as the tone adaptation rule in its brand-review skill.